Filling a week or month of social posts across accounts in one batch, with the posts spaced at the workspace's preferred times, is a calendar-planning task. For a user who wants that planning and scheduling done through Antwork, the Antwork social-media plugin for Claude provides a skill called `antwork-calendar`.